**I've always understood `renderVideo()` to be the standard call for drawing a participant's video in Zoom's Video SDK for Web. It's doing nothing for me, so my arguments must be wrong, right?**

The method itself is what the guidance points at. According to the video-sdk/web skill in the partner-built Zoom plugin for Claude (anthropics/knowledge-work-plugins repository), `renderVideo()` is deprecated, and the answer when it doesn't work is to use `attachVideo()` instead. Note what the replacement gives back: `attachVideo()` returns a VideoPlayer element, which your code then appends to the DOM. The skill, which is based on Zoom Video SDK for Web v2.3.x, sends readers with this problem to its Video Rendering example at `examples/video-rendering.md`.